**Briefing: the Magic Patterns plugin for Claude**

Magic Patterns has a plugin in the Claude marketplace, the part of claude.com that lists plugins users can add to Claude. Its page is at claude.com/marketplace/plugins/magic-patterns and carries the tagline "Discuss and iterate on Magic Patterns designs".

*The product behind the plugin.* The marketplace listing describes Magic Patterns as "an AI agent specialized in frontend design." Two things therefore share the name. One is Magic Patterns itself, the frontend design agent. The other is the plugin, which brings Magic Patterns designs into a conversation with Claude.

*What the plugin is for.* With the plugin, a user can talk through a Magic Patterns design and iterate on it directly from Claude. The listing names both activities: discussing a design, and iterating on it, which means revising it in successive rounds.

*The tools it provides.* A tool is a named operation that a plugin makes available to Claude. The Magic Patterns plugin lists three of them:

- `get_design`
- `read_files`
- `update_design`

Two of the three names refer to a design (`get_design` and `update_design`), and one refers to files (`read_files`). The listing gives these tools by name only, without descriptions or parameters.

*Adding it.* The marketplace page has an "Add to Claude" link, which opens in a new tab.